**When Claude gives me an address or a distance through the Mapbox connector, that's looked up live rather than recalled, isn't it?**

That matches what the connector's listing in the Claude marketplace says. Under the heading "Location answers you can trust," it states that addresses, places, coordinates and distances "come from live Mapbox data instead of the model's memory." The claim names those four kinds of information and is the listing's own description of the connector. It fits how the connector is presented overall: you describe a map, dashboard or location app, and Claude builds it using live Mapbox data.